**Q: We're rolling out Claude for Government across several bureaus, each with its own organization. Do I have to set up login separately for every one of them?**

No. In Claude for Government, identity and access are configured once at the tenant level, and every organization in the tenant shares that configuration. A tenant administrator does this on the Identity and access page, which is where you verify your email domains, connect single sign-on and SCIM to your agency's identity provider, and write the routing rules. Routing rules are what place each person in an organization, so one identity setup serves all your bureaus while the rules control who lands in which one. Mapping directory groups to seat tiers and roles is a separate task, covered under Group mappings.